**Q: Before my team tries the XO Medtech plugin for Claude, I'd like to confirm something: it checks with the user before sending a contact to our CRM, correct?**

Correct. The `push-approved-to-crm` skill in the XO Medtech plugin works with the user's confirmation at each step. It approves a contact's outreach email in XO Medtech, and it sends three things to the organization's connected CRM: the contact, the contact's company and the email.

The approval happens in XO Medtech itself, and the destination is the CRM that your organization has connected. The skill's description puts "the user's confirmation at each step" on the process, which covers approving the email as well as sending the contact, company and email onward.